**Step 3 of tres-data-collection-commit**, a TRES Finance plugin skill for Claude Code, asks whether on-chain data collection should run on all wallets in the Tres Finance org or on specific wallets. For all wallets, `internalAccountIds` is set to `null`, either by passing `null` or by omitting the field from the variables of this mutation:

```graphql
mutation TriggerCommit(
  $balancesOnly: Boolean
  $internalAccountIds: [ID]
) {
  triggerCommit(
    balancesOnly: $balancesOnly
    internalAccountIds: $internalAccountIds
  ) {
    status
    message
    commitId
  }
}
```